**Skillfully**

Skillfully is a small recruiting company based in North America and the subject of an Anthropic Claude Platform case study. It uses Claude to power AI job simulations, interactive scenarios modeled on realistic workplace situations in which candidates demonstrate their real abilities. The simulations complement conventional resumes, so an employer can watch what an applicant does in a role-like setting. The case study presents this approach as a way to make skills-driven hiring more equitable and effective for both employers and job seekers.